**Permission rules run ahead of the auto mode classifier**

Allow, ask and deny permission rules in Claude Code apply before the auto mode classifier, the check that reviews tool calls in place of routine prompts. For example, these `permissions.ask` rules are evaluated first, so by default you see a prompt for commands beginning with `git push` or `gh pr create`. A push written as `git -C <dir> push` doesn't match them.

```json
{
  "permissions": {
    "ask": [
      "Bash(git push *)",
      "Bash(gh pr create *)"
    ]
  }
}
```